**Troubleshooting: the prompt caching forecast is wrong after a move from Claude Opus 5**

**What you see.** A spreadsheet predicted cache read costs correctly on Claude Opus 5. With Claude Opus 5.6 prices entered, its cache read line is twice the real amount.

**Why it happens.** The spreadsheet multiplies the base input price by a fixed 10%. A cache read, the charge for reusing prompt content that was cached earlier, has no single rate across models:

- 2.5% of base input on Claude Fable 5.2, Mythos 5.2, Fable 5.1 and Mythos 5.1
- 5% on Claude Opus 5.6, Opus 5.5, Sonnet 5.6 and Sonnet 5.5
- 10% on other models, Claude Opus 5 included

Claude Opus 5 lists input at $5 per million tokens (MTok), so 10% gives its $0.50 / MTok read price. Claude Opus 5.6 lists input at $4, and 5% of that is $0.20, where the spreadsheet computed $0.40.

**Fix.** Store the read percentage per model, next to the base price.

**Check these cells too.** For traffic that stays on Claude Opus 5, a 5-minute cache write costs $6.25 / MTok and a 1-hour cache write costs $10 / MTok. Prompts shorter than 512 tokens fall below that model's minimum cacheable length, so the forecast should give them no cache savings.

For traffic that moves, change output from $25 to $20 / MTok. Note the other changes on Claude Opus 5.6 as well: default effort goes from `high` to `medium`, thinking goes from adaptive to adaptive and always on, and the knowledge cutoff goes from May 2026 to Oct 2026. The 1M context window and 128K max output carry over unchanged.